**Stop copying texts into one app and pasting answers into another**

Priya coordinates volunteers for a community garden. Every week she copies chunks of text messages into a chat window, asks for help sorting them out, and pastes the answer into her Notes app. The shuffling takes longer than the thinking.

Claude can remove those steps because it connects to everyday tools and apps through the Model Context Protocol (MCP). With connectors enabled, Claude pulls context directly from Messages or Notes and saves organized information back to those apps, so Priya has no need to copy, paste or switch between tools.

For Messages and Apple Notes, the connections are two extensions of Claude for Desktop on a Mac: "Read and Send iMessages" and "Read and Write Apple Notes". Once they are installed, Priya names the thread she means and asks Claude to save the result as a note.